`deadline-calculator`, the worker that computes deadlines in the Renewal Watcher template (anthropics/claude-for-legal), uses default lookahead tiers of overdue / 30 / 60 / 90 / 180 days. Teams whose renewal cycle is shorter, such as SaaS order forms under one year, or longer, such as multi-year enterprise MSAs with 12-month notice windows, should adjust the tier thresholds. The change is made in the deadline-calculator prompt and in the corresponding sections of `alert-writer.yaml`.